Breakdown-diagnosis, a skill in Anthropic's Claude for Manufacturing plugin, pulls a sensor window as the second step of its workflow. The window is a configurable period of sensor data before the failure. Claude is instructed to read excursions, trends and step changes in that data, and not just the points where a threshold was breached. The skill's illustration is a vibration reading that climbs for six hours and never crosses its alarm limit, which it calls "a bearing failing in plain sight."